**Writing ports, multiple hosts and another universe domain**

Take a Google credentials file for Claude Desktop on 3P, version 18.57950.2 or later, whose `universe_domain` is `example.net` rather than `googleapis.com` and whose `token_url` uses port 8443 on the organization's own host. The domain is listed with the prefix `sts.`, any port besides 443 follows the host after a colon, and a comma divides the entries:

```text
sts.example.net,token.example.net:8443
```

That value goes in the `env` of the Claude Code managed settings (new ones can replace Claude Desktop's policy and sandbox), under `CLAUDE_CODE_GOOGLE_CREDENTIAL_HOSTS`.